A developer named Tomás wants his assistant to reach Salesforce only when someone asks about customer records, and to let go of it afterward. He is unsure which messages should travel between the model, his host application and the server.

Dynamic server management in the Model Context Protocol (MCP) covers this: the host connects servers on demand, using a registry of what is available. An example flow runs in this order:

1. The model calls `search_available_servers("CRM")`. The host queries its registry and reports that a Salesforce server is available but not connected.
2. The model calls `enable_server("salesforce")`.
3. The host sends `server/discover` to the server and receives supported versions and capabilities.
4. The host sends `tools/list` and receives tool definitions, then tells the model the server is connected.
5. With the task complete, the model calls `disable_server("salesforce")`, and the host disconnects the server and frees the context.